**`error.details.error_code` in Delete Invite errors**

`error.details.error_code` is the location in the response body that holds the error code when the Claude API's Delete Invite endpoint returns one of its listed errors. An example value is `sandbox_egress_restricted`, which is returned with HTTP status 403. Delete Invite is a beta organization endpoint, called with `DELETE /v1/organizations/invites/{invite_id}` to delete a pending invite.